`commerce-common` is a package in Anthropic's GitHub repository anthropics/commerce-agents, imported as `commerce_common`. It holds the mechanisms that both of the repository's agent roles build on, organized as one module per mechanism. Those roles are the shopping agent, which a business embeds in its app for customers, and the merchant agent, which staff use to run the back office. Each role has a package, `shopping_agent` or `merchant_agent`, that adds its own types, prompts, tool contracts and gates on top of the common code. The runtimes import both the common package and the role packages.